Appointments at a piano studio run from 15 to 90 minutes in 15-minute steps. The studio's PHP scheduler has Claude read parents' emails and fill in a lesson length, and the developer has been guarding the result with hand-written `if` statements.

With structured outputs in the Claude PHP SDK, where a class defines the schema for Claude's response, those rules can be declared through the `#[Constrained]` attribute:

```php
#[Constrained(minimum: 15, maximum: 90, multipleOf: 15)]
public int $lessonMinutes;
```

The Claude API does not enforce `minimum`, `maximum` or `multipleOf`. The SDK handles them in three steps: it strips them from the schema that it sends, appends them to the field's description so that Claude can read them, and validates the response against them. The sent schema therefore types the field as a plain integer, and the check that a value such as 20 breaks the rule takes place in the SDK once the response arrives.